**What `build-report.mjs` produces**

`build-report.mjs` is the full report viewer for the claude-api skill's eval hill-climbing workflow (`/claude-api hillclimb`), which improves a Claude app round by round against a fixed eval. It writes one self-contained file, `report.html`, into the flow directory `.claude/hillclimb/<flow>/`. That page holds four things: an exec-summary table, trend charts, a side-by-side transcript comparison, and the diffs for each round's change.